A customer-support head can see that a refund-handling skill is busy, but not who on her team relies on it. Her developer was about to issue one filtered request per agent and merge the answers.

The `group_by[]` parameter on the Claude API's Get Skill Usage endpoint does that breakdown without the loop, for Claude Enterprise organizations using an API key with the `read:analytics` scope:

```
GET /v1/organizations/analytics/skills?group_by[]=user_id
```

Three dimensions are supported: `product`, `rbac_group_id` and `user_id`. Anything else returns 400, and the parameter holds at most 100 entries. Each grouped row carries the requested dimension values as additional fields, here the member's id. Grouped results paginate through `next_page` just as ungrouped ones do. Adding `order_by` to a grouped request returns 400.